**Before I give our identity provider sync a more powerful credential, is there anything that could go badly wrong?**

Yes: it could strip your Claude Console organization of its admins. A script that copies members and their roles from another system, such as an identity provider or an HR system, writes those changes through the Admin API. If its credential can manage admins, the script is able to remove your admins or take away their admin role.

Read how the script treats admins before it runs with such a credential. An admin's access token from `ant` CLI sign-in can manage admins, and so can an API key under the exception for API keys. An access token from a federation rule with the `org:admin` scope cannot.